A team runs a support bot for an online shoe store. The same long system prompt goes out every few seconds all day, and an engineer proposes paying for longer retention so that it never has to be reprocessed.

Prompt caching in the Claude Messages API lets the API resume from a stored prompt prefix, and entries live for 5 minutes by default. For this traffic, that default is the right setting. A prompt sent more often than every 5 minutes keeps refreshing its 5-minute entry at no additional charge, whereas the 1-hour duration comes at additional cost. The team marks the system prompt block with the plain form and leaves out `ttl`:

```json
"cache_control": {"type": "ephemeral"}
```